A music teacher's booking site hosts lessons through embedded Zoom meetings, and the freelancer who built it gets complaints that the teacher's picture is not as sharp as hoped. Before promising higher resolution, he wants one line of code that tells him whether the current page can use the high-definition features at all.

The browser-support reference in the Zoom plugin for Claude tests this by checking for SharedArrayBuffer, a browser feature that the Zoom Meeting SDK for Web needs for HD:

```javascript
// Check SharedArrayBuffer for HD features
const hasHD = typeof SharedArrayBuffer === 'function';
```

The reference marks sending 720p video, 1080p for webinar attendees and background noise suppression as requiring SharedArrayBuffer, and says the COOP/COEP headers must be enabled for it. If `hasHD` is false, those headers are worth checking on his server.